**Q: Since Anthropic hosts the Enterprise Admin Console, I figured the tokens from our users' provider logins get kept on Anthropic's side. Is that how it works?**

No. When a user completes a sign-in to your inference provider, Claude Desktop stores the resulting tokens only on that user's device. Anthropic holds your user list and the settings you save in the console.

A token can still travel beyond the device. If you, as the administrator, allow SSH hosts, Claude Desktop can pass the token in use to those hosts. And with an LLM gateway that uses your identity provider, the app sends the user's token to the gateway on every request so that the gateway can validate it.